Finding a weekend hike and narrowing the options can happen inside one Claude thread, as Anthropic described it on April 23, 2026. After the request for a recommendation, nearby trails fitting the person's preferences come up, and follow-up requests for a shorter, more scenic or dog-friendly route adjust the results in place. The trails in this example come from AllTrails, one of the everyday-life connectors that link outside apps to the Claude apps.